**Should my retry logic resend a tool result that Claude Managed Agents rejected with 400 during a workflow run?**

Check the thread before you do anything. Find the call's thread, named by the event's `session_thread_id`, in the session's thread list. A status of `terminated` means that the server archived the thread and your result came too late, so drop it. In Python the refusal surfaces as `anthropic.BadRequestError`.

Tool confirmations behave differently, which makes lateness harder to spot. A `user.tool_confirmation` that arrives too late returns 200, and that 200 doesn't mean the tool ran, so don't record the action as done on the strength of it. Both cases concern threads of a workflow run, the background execution of a multi-agent program that the agent writes, in the Claude Managed Agents beta.